**I assumed "validating" an external key just checks that the config looks well formed. Why did my call take so long to come back?**

That assumption is mistaken. The Validate External Key endpoint in the Claude API's beta organization API does real work against your KMS (key management service). When you call `POST /v1/organizations/external_keys/{external_key_id}/validate`, Anthropic performs an encrypt/decrypt roundtrip using the configured KMS key, and it waits up to 30 seconds for the result. A response can therefore take a while to arrive. If the roundtrip succeeds, the response `status` is `success`. If it fails, or if it times out, `status` is `failure` and the `error` field holds a message.